A paralegal at a furniture maker knows a copycat only by its storefront name and needs to learn who is really behind it and how large it is. The counterparty diligence step of the cease-desist skill, in Anthropic's claude-for-legal ip-legal plugin, starts with those two questions.

For the legal entity, it collects the exact corporate name, state or country of formation, registered agent and any `d/b/a` aliases. These come from USPTO/EUIPO ownership records, state Secretary of State business searches and public company filings, if any. An unconfirmed source gets the tag `[SME VERIFY]`, marking it for verification.

For size, it gathers approximate headcount, revenue band if publicly known, funding if a startup and parent company if a subsidiary, from public sources such as LinkedIn, press, Crunchbase and SEC filings. If size can't be determined, the skill says to flag that honestly.